**Automatic compaction in Claude Code**

Automatic compaction is the Claude Code behavior that compacts the conversation before the context window fills. Its purpose is to let a long session keep going without the user having to manage it. Compaction of this kind happens by default, and it is one of the reasons Claude Code usually works well in a fresh session with no setup.